A developer building a test bot for a photo editor sends a picture of the screen, then adds a line underneath: "Click the crop icon in the toolbar." Clicks sometimes land on the neighboring icon, and she wonders whether the layout of her message matters.

It does for the computer use tool, which gives Claude mouse, keyboard, and screenshot control of a desktop through the Claude API. When a user turn's `content` array holds both an instruction and a screenshot, the instruction text should be placed before the image. Providing the description of the target before the image is processed improves click accuracy.

Her fix is to swap the two items, so that the sentence about the crop icon is first in `content` and the screenshot `image` block is second.